**The Config tab of `/sandbox` and `Edit` rule wildcards**

In a Claude Code session on Linux or WSL2, the **Config** tab of the `/sandbox` command shows a warning for `Edit` permission rules that contain any wildcard other than a trailing `/**`. Such wildcards don't work for sandboxed commands. To get the intended coverage, add each path the rule should cover, or the directory holding those paths, to a `sandbox.filesystem` list: `allowWrite` when the `Edit` rule is an allow rule, and `denyWrite` when it is a deny rule.